**Troubleshooting: a second `requires_action` and no sign that your input was read**

*Applies to:* Claude Managed Agents (beta, header `managed-agents-2026-04-01`), sessions with async tools, where the agent's scripts make the tool calls.

**Symptom.** A thread is idle at `requires_action`, and at least one call waits on you. You send a message, or you answer one of several waiting calls. The thread goes idle again with `requires_action`, and nothing reflects what you sent.

**What to check.** Look in the session's events for a `session.error` whose `retry_status` has the type `exhausted`. The field is `retryStatus` in the Java and PHP SDKs and `RetryStatus` in the C# and Go SDKs. Then see whether the error came from outside a model request.

**Likely cause.** An `exhausted` error from outside a model request can hit while the server starts to run a thread again, and that includes the moment right after your input. It can happen on any thread, not only the primary one. When a call is still waiting on you at that point, the idle event repeats `requires_action`.

**State of the thread.** The scripts are still open. Your message or answer is unread, and it stays so until the thread gets another input.

**What to do.** Give the thread its next input, such as an answer to a call that still waits.

**A different symptom.** If the answer you sent was for the last waiting call, the same error gives an idle event with `retries_exhausted` instead, even though scripts are open.